# Authentication errors during an SSH disconnect

A turn in a Claude Desktop SSH remote session can fail with an authentication error while the app is disconnected. The Claude Code engine on the host keeps sending model requests only until the provider or gateway refuses the credential it holds. For a turn that might outlast that credential, have the user keep the device awake and connected. An HTTP 401 from the provider or gateway (on Amazon Bedrock, the expired-token 403) then triggers Claude Desktop's renewal of the expired credential.